Text labels such as `Image 1:` and `Image 2:` introduce each picture in a multi-image Claude API request, so the prompt and follow-up turns can refer to images by name. Each label is a short `text` block placed just before its `image` block, and the question comes last. In this Python SDK example, `image1_data` and `image2_data` hold base64-encoded PNG strings:

```python
client = anthropic.Anthropic()
message = client.messages.create(
    model="claude-opus-5-6",
    max_tokens=1024,
    messages=[
        {
            "role": "user",
            "content": [
                {"type": "text", "text": "Image 1:"},
                {
                    "type": "image",
                    "source": {
                        "type": "base64",
                        "media_type": "image/png",
                        "data": image1_data,
                    },
                },
                {"type": "text", "text": "Image 2:"},
                {
                    "type": "image",
                    "source": {
                        "type": "base64",
                        "media_type": "image/png",
                        "data": image2_data,
                    },
                },
                {"type": "text", "text": "How are these images different?"},
            ],
        }
    ],
)
print(message)
```